Why does a request about Claude's tool calls arrive without the user's question? Inference hooks (Claude Enterprise only) already delivered the earlier conversation to the AI security server in the prompt frame preceding that model call. The two requests share `session_id` where it is set, but their opaque `request_id` values are separate. The tool call frame holds just the new `assistant` message: any `text` blocks plus a `tool_use` block for each listed call, in the order produced. Earlier messages may be added in front later, so take the final item of `messages`.